Every time a new API key is needed, Marisol, an IT administrator, copies it by hand onto the machines that run her company's Claude Code cloud sessions. She would rather have saved credentials attached to requests as they go out.

The self-hosted Agent Proxy does this for Claude Code self-hosted environments (public beta on Team and Enterprise plans, off by default). It is a proxy that she runs in her own network, and it adds credentials from the organization's Claude Tag bundles to sessions' requests. She points each runner, the program that executes sessions, at it with `--agent-proxy-url`, and applies the runner egress rule, because only that rule stops sessions from reaching other hosts directly.

The proxy is itself in public beta and needs Claude Tag. It also sends request details to Anthropic, which can include secrets that sessions send, such as cookies, API keys in headers, and query-string tokens.